Who does AI governance at a company, and who is accountable for it, is something Anthropic's ai-governance-legal plugin asks about during setup. The questions cover team size, whether there is a standalone AI ethics or responsible AI group or the duty is housed in legal, privacy or security, which department (legal, procurement or IT) manages AI vendor relationships, and whether someone such as a CISO or CPO owns AI risk. Claude puts these questions in Part 4, "Governance and escalation," a step of roughly 2 minutes in the plugin's cold-start-interview skill in the claude-for-legal repository.